**Tool call waiting for approval under `auto`**

*I assumed tool approvals in Claude Managed Agents only came up with `always_ask`. I'm using `auto`, yet a tool call paused anyway. Is that a bug, and how do I unblock it?*

That pause is expected. A tool call can pause for approval in two situations: under `always_ask`, and under `auto` when the server reached no determination about the call. A client using `auto` therefore still needs a way to answer approval requests.

Respond with a `user.tool_confirmation` event, which either approves or denies the paused call. Send it to the session through `POST /v1/sessions/{id}/events`, or with `client.beta.sessions.events.send` in the Python SDK. While blocked on that confirmation, the session sits idle with `stop_reason: requires_action`.